An IT manager at a federal bureau is updating the agency's inventory of systems. One line covers the browser-based Claude service that staff used before moving to the desktop app, and the column asking how long the stored data remains is still blank. He has been clicking through the admin portal hoping to find a number.

The service in question is Claude for Government Web, the retired web app. Anthropic does keep its conversations, projects, and files so that users can import them, but the question of how long an agency's data is kept goes to the agency's Anthropic representative. He should ask that representative and fill in the column with the answer he receives. The same contact handles legal holds and records requests that cover the web app.